A podcast-editing service knows that fixed reasoning allowances are deprecated for Claude Opus 4.6 on the Claude API. One developer proposes a workaround: send those requests through a cloud provider, on the guess that the setting has a better standing there.

Switching platforms leaves the status unchanged. Extended thinking, meaning `thinking.type: "enabled"` with `budget_tokens` on the Messages API, is deprecated on Claude Opus 4.6 and Claude Sonnet 4.6 on Amazon Bedrock (bedrock-runtime), Claude Platform on AWS, Claude Models on Google Cloud (Anthropic managed and Google managed) and Microsoft Foundry hosted on Anthropic. On those platforms only Claude Opus 4.5 and Claude Haiku 4.5 have the available status.

The recommended alternative is adaptive thinking. The service removes the budget from each request, changes the thinking type to `"adaptive"`, and chooses an effort level to manage depth and cost.